**I replaced the Cloud KMS key for our Google Cloud EFS project, then retrieved the data controls, and the old key isn't in `retired_keys`. Did something go wrong?**

Not necessarily. In Enterprise Frontier Safeguards (EFS), which is in beta on Google Cloud's Agent Platform, an old key moves to `retired_keys` only after EFS has stopped using it for new data. Old Cloud Storage buckets work the same way with `retired_buckets`.

Keep the key working in the meantime, with the access you granted, and retrieve the project's data controls again later. Once the key is listed as retired, you'll see an `expires_at` time there. That time is how long you must keep it, because Anthropic still needs the key for data already stored.